**`on_hold` goes back to False in three cases only**

`on_hold` marks a Linked billing customer's refresh token as possibly used, and Anthropic's Python refresh sample (Claude Platform OAuth, beta) clears it in just three cases. The first request failed to connect; the first request got a refusal that keeps the refresh token; or the refresh succeeded and new `ConnectionTokens` were saved, whose defaults carry no hold. It stays True after a lost refresh that couldn't be recovered, after `invalid_grant`, and after a failed write of the new tokens.

```python
on_hold: bool = False  # True: the refresh token might have been used
hold_reason: str | None = None  # "lost" or "invalid_grant"
```